**Which Opus versions can be counted on bedrock-runtime?**

*Our stack uses Amazon Bedrock (bedrock-runtime) and we only run Opus. I'd like to show users an input size before they submit long prompts. Which versions allow that, and how?*

Two Opus models support token counting on Amazon Bedrock (bedrock-runtime): Claude Opus 4.6 and Claude Opus 4.5. Token counting estimates a message's input tokens ahead of sending, and on this platform the request goes through Amazon Bedrock's `CountTokens` API.

Other Opus versions, such as Claude Opus 4.7 or Claude Opus 5, aren't among the supported models on bedrock-runtime. The platform's complete set is four models, the remaining two being Claude Sonnet 4.6 and Claude Haiku 4.5. Amazon Bedrock and Claude Platform on AWS, which are separate platform entries, cover all models.